Kenji labeled his Claude Code session `billing-work` in the morning. After wiping the conversation to begin something else, he noticed the blank one carried the same label. What he had really wanted was to tag the finished conversation so he could find it later.

This is how `/clear` treats names. Run with no argument, it starts an empty context, and the new session holds on to any name set with `--name` or `/rename`. An AI-generated session title, the short summary Claude Code writes for an unnamed session, is not carried forward.

To label the conversation he is walking away from, Kenji passes a name to the command:

```text
/clear release-prep
```

The saved, outgoing session is now called `release-prep`, and the new session begins without a name. He can return to the old one with `/resume release-prep`.